**I downloaded Claude Tag's network export and the request I was looking for isn't in it. So Claude never made that call, right?**

You can't conclude that. The **Network events** tab of the Claude Tag Activity page provides an hourly JSON export of the outbound requests Claude made through Agent Proxy, which you download by selecting a date and hour. That export is best effort. Some Git and MCP traffic isn't included, and a request can go through without producing an entry. A missing entry therefore doesn't show that Claude didn't make the request.

Check the connected service's own audit log as well. If your organization is on the Enterprise plan with the Compliance API enabled, also read the session's transcript, which includes Claude's tool calls and their results.